**Q: If AI makes software easier for anyone to build, why does Brex think it can stay ahead?**

A: David Horn, who leads AI at the financial platform Brex, addressed this in Anthropic's case study on the company. He accepts the premise: "As AI makes software development more accessible, technical features alone won't differentiate solutions." His answer is that Brex's edge lies elsewhere. "What will really matter is our expertise in compliance and our strategic collaborations—things AI can't replicate," he said. Horn added that compliance expertise and strategic collaborations are exactly the areas where Brex excels, and he gave them as the reason the company will continue to lead in spend management. That claim of continued leadership is Horn's own assessment of Brex.